# Worked Example: Reconnaissance-Then-Action on a Running App

Suppose a dynamic web app is already being served at `http://localhost:5173` and Claude is asked to test its buttons. Anthropic's webapp-testing skill, from the anthropics/skills repository, handles this case with a four-step Playwright pattern called reconnaissance-then-action. In the code below, `page` is a Playwright page created with `browser.new_page()`.

**1. Navigate and wait for `networkidle`.**

```python
page.goto('http://localhost:5173')
page.wait_for_load_state('networkidle')
```

Skipping the second line is the common pitfall that the skill warns about. On a dynamic app, the DOM (the page's rendered structure) should not be inspected until this wait has finished and the JavaScript has executed.

**2. Take a screenshot or inspect the DOM.** The skill shows three calls for this:

```python
page.screenshot(path='/tmp/inspect.png', full_page=True)
content = page.content()
page.locator('button').all()
```

The first saves a full-page screenshot to `/tmp/inspect.png`, the second stores the page content in `content`, and the third collects all of the buttons.

**3. Identify selectors from the rendered state.** A selector is the expression by which a script finds an element. Working from the inspection results, Claude picks descriptive ones, as the skill's best practices recommend: `text=`, `role=`, CSS selectors or IDs.

**4. Execute actions with the discovered selectors.** The script now acts on the buttons using the selectors found in step 3. The same best practices call for appropriate waits, and they name two methods for adding them, `page.wait_for_selector()` and `page.wait_for_timeout()`.